`content_scan` is the field of a Plugin object in the Claude Plugins API (Claude Enterprise only) that describes the content scan of the served version. It is null when that version has not been scanned. Inside it, `assessment` gives the verdict as `pass`, `warn`, `fail` or `unknown`, and it is set only when `status` is `completed`. A `warn` needs care, because it can stand for a `fail` that was allowed in claude.ai.